**Q: No `refresh_token` in my Linked billing exchange response, only an `access_token`. Bug?**

Check the scope you requested. In the Linked billing beta of Claude Platform OAuth, a `refresh_token`, which gets new access tokens, comes back only when the approval asked for `billing:attribution offline_access`. That scope needs **Offline access** turned on for your app.

The `access_token` you did receive belongs to the customer and is separate from your operator service account's token. It can bill that one customer only, for up to 1 hour. Treat both tokens as secrets. When you do request a refresh token, save it right away: you can't get it again unless you unlink the customer and they link again.